**Why a host's AWS profile for Claude should be limited to inference**

On a Linux or macOS host reached over SSH, the AWS profile that a Claude Desktop on 3P (third-party inference) Code session signs in with is also used by Claude's `aws` commands there. For that reason its permissions should cover inference and nothing more. The profile has to exist for every user on every host. One exception changes precedence: a host's launcher leads when `claudeCodeProcessWrapperEnabled` is on. The profile's name must match the value of `inferenceBedrockProfile`, a key that has no effect on Amazon Bedrock Mantle.